# Troubleshooting: Claude thinking blocks are empty in Go

**Symptom.** A program built on the Anthropic Go SDK calls Claude Opus 5.6. The response contains `ThinkingBlock` items, which hold Claude's internal reasoning, but `b.Thinking` prints nothing:

```go
for _, block := range resp.Content {
    switch b := block.AsAny().(type) {
    case anthropic.ThinkingBlock:
        fmt.Println("[thinking]", b.Thinking)
    case anthropic.TextBlock:
        fmt.Println(b.Text)
    }
}
```

**Check the reader first.** This loop is correct. A type switch over `block.AsAny()` separates the two kinds of content, with `b.Thinking` for reasoning and `b.Text` for the answer.

**Cause.** The display setting decides whether thinking text is returned. Its default is omitted on Fable 5/5.1/5.2, Mythos 5/5.1/5.2, Opus 4.7+ and Sonnet 5+, which leaves the thinking text empty. An empty string does not mean that thinking is off. Claude Opus 5.6, Claude Sonnet 5.6 and Claude Opus 5.5 always have thinking on, and a request with `Thinking` unset is treated the same as one that sends the adaptive union. Adaptive means that Claude chooses when and how much to think.

**Fix.** Opt in to the summarized display on the adaptive parameter:

```go
adaptive := anthropic.ThinkingConfigAdaptiveParam{Display: anthropic.ThinkingConfigAdaptiveDisplaySummarized}
```

Then set the field inside `anthropic.MessageNewParams`:

```go
Thinking: anthropic.ThinkingConfigParamUnion{OfAdaptive: &adaptive},
```

The variable is declared first so that its address can go into `OfAdaptive`. Searching the package for `ThinkingConfigParamOfAdaptive` will turn up nothing, since the Go SDK does not ship that helper.